**Decision guide: when a Zoom bot's video or audio is missing**

The Zoom plugin's "Send Raw Data (Virtual Camera & Microphone)" guide covers Windows applications that use the Zoom Meeting SDK to send their own media into a meeting. Three of the common issues it lists involve output that is absent altogether, and each has its own place to look.

**Is no video showing?** Check the join parameters. The guide gives `isVideoOff = true` as the cause and `isVideoOff = false` as the solution. Its complete video bot example joins this way:

```cpp
params.isVideoOff = false;  // Video ON to use virtual camera
```

**Are frames not sending?** Check the callbacks, which are the methods that the SDK calls on your class when it is ready to send. The guide attributes this failure to blocking in a callback and warns that sending frames there will block the SDK. Start a separate thread and let it do the sending:

```cpp
void onStartSend() override {
    running_ = true;   // Signal thread to start
    std::thread([this]() { SendLoop(); }).detach();
}
```

**Is the virtual microphone silent?** Check how much audio goes out in each piece. According to the guide, silent audio results from a wrong chunk size, and the fix is to use chunks of 640 bytes.

The three fixes sit in different parts of the program. The `isVideoOff` flag is set before the call to join, the thread is launched when the SDK signals that sending can start, and the 640-byte size applies to the audio being sent.